"The file exists, I just checked," insists a developer of a fantasy-football advisor. Before each question his code fetches the details of the weekly stats sheet, gets a normal answer, and then watches the call to Claude fail.

The sheet has expired. In the Files API on the Claude API, a file past its `expires_at` timestamp loses its content but not its record. A Messages request that references it fails before inference, and `GET /v1/files/{file_id}/content` returns a 404 error. Meanwhile `GET /v1/files/{file_id}` keeps returning metadata for up to 30 days, with `expires_at` in the past, and the file continues to show up in list responses during that window. A successful lookup is therefore no proof of a usable file. His check should compare `expires_at` with the current time, treat `null` as no expiration, and upload a fresh sheet when the date has passed.